**Q: I never see Claude's thinking in Claude Code. How do I read it? And if it's hidden, I'm not paying for it, am I?**

You are paying for it. All thinking tokens generated are charged, including those that are collapsed or redacted.

Claude Code collapses thinking output by default. Press `Ctrl+O` to toggle verbose mode, which displays the reasoning as gray italic text. Interactive sessions on the Anthropic API get redacted thinking blocks by default, so expanding alone doesn't give you the full summaries there. Set `showThinkingSummaries` to `true` in your settings to make them available when you expand:

```json
{
  "showThinkingSummaries": true
}
```

On models that support adaptive reasoning, the effort level is the primary control for how much thinking happens.